**Q: I'm reconciling Claude API costs for a long agent session that used compaction. I'd been treating the summarizing as free server housekeeping. Was that wrong?**

Yes. Compaction, the server-side edit that summarizes a conversation and continues from the summary, makes a summarization call, and that call is billed like any other request. You will find it under `usage.iterations`, so include that field when you total the session's cost.

Count this charge when judging whether compaction is worth enabling. It pays only in sessions long enough to need it. In the runs Anthropic measured for the platform documentation, it took roughly a third off the bill on the long run and saved nothing on the short run.